A sysadmin at a textile manufacturer writes a terminal cheat sheet for inspecting the company's Claude Enterprise (claude.ai) organization. One note says that adding the number 10 to any listing "shows ten rows." A teammate finds that this holds for people but that the listing of teams is not capped the same way.

The note needs two entries, because the `--limit` flag of the `ant` CLI means different things for different Admin API resources. For member lists and invite lists, `--limit` sets the total number of results. For group lists and custom-role lists, it sets the page size, meaning how many records each page holds.

So `--limit 10` returns up to ten members or ten invites, but on groups or roles it only sizes the pages. The SDK differs again: when code iterates over results, `limit` is the page size and further pages are fetched automatically.